In a spreadsheet that nobody enjoys updating, the developer of a sheet-music practice app records which screen triggered which Claude call. The app has a sight-reading coach and a theory quiz, and when a student reports a bad experience, he searches the rows by hand for the matching call.

OpenTelemetry tracing on Claude Platform can replace that spreadsheet. Each Claude request can be seen inside the application's own traces, linked to the user or the feature that sent it. A trace is the full record of one request through the system, and a span is one step in it, such as a model request. Because the app uses the Anthropic SDK, he can begin with SDK tracing by registering a tracer provider in code, with no permission needed. The results appear in the observability platform that the app already uses.